Checking support for a feature that appears on neither the supported nor the unsupported list for Claude in Amazon Bedrock takes two steps. First, locate the feature in the Features overview and open its page. Second, read the part of that page headed Availability. The entry that corresponds to the `bedrock-mantle` endpoint is the one named "Amazon Bedrock".